**Describing a document sent at session start**

A document included in a deployment's opening user message is described by where its data comes from, what it is called, and any extra context given to the model about it. Those map to `source`, `title` and `context`, each read-only. Together they form the `document` block, found under `initial_events.user_message.content` when the `anthropics/anthropic` Terraform provider reads a deployment through its `anthropic_beta_deployment` data source.

```text
initial_events
  user_message
    content
      document
        context
        source
        title
```